**Do I script the git steps myself for pull request work in Claude Managed Agents, or can I just describe the job?**

Describe the job. When your agent declares the GitHub MCP server, it can create branches, commit changes and push them. You set that off by sending the session a `user.message` event written in plain language. In Python:

```python
client.beta.sessions.events.send(
    session.id,
    events=[
        {
            "type": "user.message",
            "content": [
                {
                    "type": "text",
                    "text": "Fix the type error in src/utils.ts, commit it to a new branch, and push it.",
                },
            ],
        },
    ],
)
```

Check the token on the mounted repository too. A public repository clones without an `authorization_token` and the agent can commit in its clone, but `git push` fails. Creating pull requests requires the `repo` scope. GitHub access in Managed Agents is a beta capability on every model.